Sandboxing, permissions, content security policy and auditability each have documented requirements for hosts that run interactive user interfaces over the Model Context Protocol (MCP). The MCP Apps Working Group counts it as a success criterion that conforming hosts implement those requirements. The criterion also names how the implementation is verified, which is by the conformance suite.